**Claude Fable rate limits by tier? And does Mythos fall under them?**

On the Claude API, Claude Fable 5.2 has the standard limits below. Claude Fable 5.1 and Fable 5 have identical numbers, in a separate allowance that those two models share.

| Usage tier | Requests/min (RPM) | Input tokens/min (ITPM) | Output tokens/min (OTPM) |
| --- | --- | --- | --- |
| Start | 4,000 | 500,000 | 100,000 |
| Build | 10,000 | 1,500,000 | 300,000 |
| Scale | 13,000 | 4,000,000 | 800,000 |

Mythos isn't included. Claude Mythos 5.2, Mythos 5.1, and Mythos 5 share a different set of limits among themselves.